**Absolute-first reporting of side-channel metrics**

Absolute-first reporting sets the order in which an eval of a Claude-powered app presents its side-channel metrics, the latency, cost and token figures recorded beside quality. The absolute numbers come first, as in "19.8 s/turn, $0.031/call, 480 output tokens." Relative changes, such as "33% faster than baseline," follow afterward. The absolute value leads because it is what the app's owner will feel in production.